# Code review: a draft secrets file for the self-hosted Agent Proxy

The secrets file tells the self-hosted Agent Proxy where to read each secret (`material`) and which hosts may receive it (`allowed_hosts`). This draft came up for review:

```yaml
team/api-token:
  material: file:/etc/agent-proxy/secrets/example-api-token
  allowed_hosts: ["*", billing, storage.googleapis.com]
```

**The id.** A slash isn't permitted. Ids are built from letters, digits, `.`, `_` and `-`, up to 256 characters.

**`"*"`.** A bare `*` is refused. A wildcard takes the form `*.` plus a domain that has at least two labels and that you control. Wildcards over some shared domains are refused as well, and a domain where anyone can register a name shouldn't get one.

**`billing`.** An exact host needs at least one dot.

**`storage.googleapis.com`.** The format is valid, but the host is shared: anyone can own a bucket there. Broad wildcards have the same weakness. One that spans all of AWS also spans endpoints belonging to other AWS customers, such as their API Gateway or S3 website hosts. Remove whatever this token doesn't need. For entries that hold an AWS or Google Cloud key, the proxy's `storage` type of block adds a block on S3 and Cloud Storage copies, though only a best-effort one.

**On dropping the list.** The author asked whether the credential's hosts on claude.ai could stand in for it. They can't: `allowed_hosts` is required, and it decides where the secret may go.

**For later edits.** Leave Anthropic's hosts off the list. If they are on it, the secret, or a Google Cloud ID token that the proxy creates, can reach Anthropic.

The approved version sends the token from its file to one host:

```yaml
example-api-token:
  material: file:/etc/agent-proxy/secrets/example-api-token
  allowed_hosts: [api.example.com]
```